**Attached files in Claude Desktop (Claude for Government)**

Attached files are those a user adds individually to a conversation in Claude Desktop on Claude for Government. Each is copied or hard-linked into a per-conversation uploads directory, which is mounted read-only in the sandbox, the local virtual machine where Claude's code runs. One caveat: where the filesystem hard-links, edits made to the original file while the conversation is open can be visible to the conversation.